Last spring, another team at a bakery franchise stopped Claude from sending delete requests to the supplier portal. Today a developer in procurement, working in a separate configuration, can't store a token for that same portal, though the hostname is spelled correctly.

The Claude Tag API, a beta that only Claude Enterprise organizations can use, keeps credentials in Bundles. It refuses a host or wildcard in `allowed_hosts` that overlaps a block entry for port 443. The check spans all of the organization's Bundles, not only the one holding the credential, and an overlap on just some methods or paths is enough. The other team's partial block is therefore the cause, and the developer should look through every Bundle's block entries for that host.

A related rule refuses any host that no credential can reach, such as one of Anthropic's own.